A database administrator must grant read access to the account a chat analytics agent will use. The warehouse holds polished reporting tables, raw event logs, half-built staging tables and analysts' scratch areas, and she is unsure where to draw the line.

Anthropic drew it at governed data for Claude Tag, the basis of its Slack analytics agent. Claude Tag's warehouse service account can read the semantic layer's output tables and the curated marts that feed them. Raw event streams, staging schemas and anything in a personal sandbox are out of its reach. In that deployment, when a question needs data beyond the boundary, the agent says so instead of guessing. Anthropic's data team regards this as the right user experience as well, because data outside the governed layer has not been validated.